Running a message thread (beta) on the Claude Messages API by hand involves several chores: marking the first request as a create, marking later ones as continues, adding the `message-threads-2026-08-12` header, and resending the whole conversation if the server can no longer continue it. One SDK object takes over all four while accepting the same fields as a Messages request. It is the thread helper, created in Python with `client.beta.messages.thread(...)`.